A maintainer has inherited a project with two awkward Claude Code skills. One, `legacy-context`, has a long description that Claude rarely needs, though it should remain listed. The other, `deploy`, describes a retired process and should drop out of sight. She doesn't want to rewrite either file.

One `skillOverrides` entry in `settings.json` covers both. The setting maps skill names to visibility values and leaves each `SKILL.md` as it is:

```json
{
  "skillOverrides": {
    "legacy-context": "name-only",
    "deploy": "off"
  }
}
```

With `"name-only"`, Claude Code lists `legacy-context` to Claude by name without its description. With `"off"`, it hides `deploy` from both Claude and `/` autocomplete. This works for her project's own skills. Overrides don't apply to skills from plugins installed from a marketplace, which she would manage through `/plugin`.